`sources.enabled` and `sources.environment_id` belong to the `anthropic_beta_claude_tag_slack_channel` data source of the public beta Anthropic Terraform provider. They report the settings level behind two Claude Tag settings for a Slack channel: whether Claude is on, and the environment its sessions run in. Both have the same six read-only nested attributes, one for each level that a value can come from.

```text
default
slack_channel
slack_default
slack_grid_channel
slack_parent_channel
slack_workspace
```